**`previous_message_id` in cache diagnostics**

`previous_message_id` links a Claude API request to the one it should be compared with in cache diagnostics, the opt-in server-side check available on some platforms. It lives in a `diagnostics` object that every request must include. The first request sends `null`, and later ones send the prior response's `id`.

```json
"diagnostics": {"previous_message_id": null}
```

`previous_message_not_found` means no comparison was made, typically because the previous request omitted the object, ran in another workspace or is too old.